An inline " - item - item" run does not render, which is why Claude must put a blank line ahead of any list and give each item a separate line when condensing a trial forecast report. The bullets themselves replace prose at one complete sentence apiece, 18 to 30 words long. Conditions and citations stay attached to their numbers, while fragments and parenthetical number stacks are ruled out. These requirements form the fourth cutting step of `condense_part.md`, a prompt template of Anthropic's Clinical Trial Forecast skill.